Peer-to-peer transmission of GPL-covered object code is allowed when the sender tells other peers where the general public can get both the object code and its Corresponding Source at no charge under subsection 6d, the option that offers access from a designated place. A related allowance covers separable portions of object code: one whose source code falls outside the Corresponding Source as a System Library can be left out when the object code work is conveyed. These provisions are section 6(e) and the paragraph after it in the GNU General Public License v3.0, printed for FFmpeg 7.0.2 in the anthropics/skills third-party notices.